**Dynamic hook configuration**

Dynamic hook configuration is the name that plugin-dev's hook-development skill, in its advanced reference, gives to changing a Claude Code hook's behavior according to project settings. The script moves into the project directory, exiting 1 if that fails, and looks for `.claude-hooks-config.json`. If the file exists, jq reads `strict_mode`, and the value "true" selects strict validation while anything else selects lenient validation. The example config also contains `allowed_commands` and `forbidden_paths`.

```bash
cd "$CLAUDE_PROJECT_DIR" || exit 1

# Read project-specific config
if [ -f ".claude-hooks-config.json" ]; then
  strict_mode=$(jq -r '.strict_mode' .claude-hooks-config.json)
fi
```